**`retry-after` on a project delete: exact wait time or a minimum?**

A minimum, counted in seconds. Suppose the Compliance API's Delete project call on a claude.ai project in the new projects experience returns 429 with a `retry-after` value of 30. You wait 30 seconds or longer and then send the call again. If the next attempt also returns 429, back off by lengthening your waits, and keep each one at or above the `retry-after` value. All of this applies only when the response has no `x-should-retry: false` header, because that header means the call should not be repeated at all. Bear in mind that a 429 can arrive after some of the project's sessions are already deleted, and those stay deleted.